**We'd like our provisioning script to create a plugin marketplace and hook it up to our Git repo. Which endpoint does that?**

There isn't one. Plugin marketplaces are created, connected to a repository, and deleted in claude.ai, not through the Claude Enterprise Plugins API.

Once a marketplace exists, your script can read it with `GET /v1/organizations/plugin_marketplaces` or `GET /v1/organizations/plugin_marketplaces/{marketplace_id}` (scope `read:plugins`). It can also set an organization marketplace's default installation setting with `POST /v1/organizations/plugin_marketplaces/{marketplace_id}` (scope `write:plugins`). That default is the value reported by each plugin in the marketplace without its own organization-wide setting. Plan for the create and connect steps to happen in claude.ai, with the script picking up afterward.